**Exposing just one tool from a big MCP server**

Our ticketing MCP server has lots of tools, and my Go app should only use `search_tickets`. I'd rather not switch the others off one by one. Does the Claude API's MCP Connector have an allowlist?

**Answer:** It does, through two fields on `BetaMCPToolsetParam`. Set `DefaultConfig` with `Enabled` false so tools are off by default, then turn on the ones you want in `Configs`, a map keyed by tool name:

```go
{OfMCPToolset: &anthropic.BetaMCPToolsetParam{
    MCPServerName: "my-server",
    DefaultConfig: anthropic.BetaMCPToolDefaultConfigParam{Enabled: anthropic.Bool(false)},
    Configs:       map[string]anthropic.BetaMCPToolConfigParam{"search_tickets": {Enabled: anthropic.Bool(true)}},
}},
```

This entry belongs in `Tools` in the Anthropic Go SDK, with `my-server` also declared in `MCPServers`. The connector is beta: use `client.Beta.Messages.New` with `anthropic.AnthropicBetaMCPClient2025_11_20` in `Betas`.